**Q: I define my tools in-process with `createSdkMcpServer`. Has anything been done about startup time for `query()` sessions that use these servers?**

Yes. Version 0.3.281 of the Claude Agent SDK for TypeScript improved startup time for `query()` sessions with in-process MCP servers, the kind that `createSdkMcpServer` builds, by running their handshake inside the SDK. The change came with one timing effect: `initialize` may wait up to 250 ms for those servers. If you measure how long `initialize` takes on 0.3.281 or later, part of that time can be this wait.